**What useful semantic retrieval on Zoom MCP depends on**

Getting useful semantic retrieval and recap-linked content from the Zoom MCP (Model Context Protocol) server involves two separate requirements, according to the Zoom plugin for Claude. One is the set of required OAuth scopes. The other is a feature prerequisite, and meeting it does not stand in for the scopes. The features in question are Zoom AI Companion features such as Smart Recording and Meeting Summary.